Developers who want to build their own agents with Claude Code as the foundation have a set of tools made for that job, called the Claude Agent SDK. Anthropic's customer case study on Spotify shows one use of it. Spotify built an autonomous agent for code migrations with the SDK, and its engineers trigger that agent through internal orchestration for large migrations or through a Slack bot for individual tasks.